**A reminder the agent seems to skip**

A video-encoding service runs an agent on Claude Opus 5.6 through the Claude API. After certain tool calls return, the application inserts a system message with a fresh instruction, for example to stop retrying a failed upload. The model carries on as though the message weren't there, and the developer has tried repeating the instruction in capital letters.

For Claude Opus 5.6, the recommended pattern when a system message following tool results is ignored is to open that system message with an introductory line, with the instruction coming after it. Anthropic's system messages guide covers the pattern.

Moving the instruction into the system prompt of the running conversation is not a safe alternative: editing the system prompt mid-conversation can fail the prefix check and return a 400 error.